# Briefing for managers: what a `quote-build` revision is meant to show

**Subject.** The `quote-build` skill in Anthropic's Claude for Manufacturing plugin, which its README describes as a reference implementation that is not actively maintained. The skill makes quote revision core behaviour rather than a follow-up feature, on the stated ground that estimators spend most of their time on revisions, not first drafts.

**The problem it addresses.** When a customer's counter is handled as a fresh quote, the skill says, a plant ends up with four versions in circulation, no record of concessions, and two people giving the same customer different prices for the same job. It regards this as entirely a failure of bookkeeping.

**Reasons for price changes.** Each revision carries a change record, and the skill singles out the "why" column as the one that matters. Six months later somebody needs to know whether a price fell because quantity rose, because a material price was re-checked and had dropped, or because somebody gave away four points of margin to win the job. The skill calls these three completely different facts, only one of which is repeatable.

**Margin.** Concessions are "shown, never absorbed." If price drops and scope stays the same, the record says that margin moved and gives the before and after, without suggesting that a cost changed. A manager uses this to see what the job is actually worth, and the estimator uses it to see how much room remains before the next round.

**Reconciliation.** Claude is told to re-run the affected buildup lines whenever a parameter changes, rather than adjust the total, and then to show the diff against the prior revision. A hand-patched total would leave the cost-basis sheet out of step with the quote's front page, the very document an estimator defends to their manager.